The single-connection limit is a constraint on Zoom WebSockets event subscriptions described in the troubleshooting guide of the partner-built Zoom plugin for Claude, part of Anthropic's knowledge-work-plugins repository. The limit applies per subscription, and opening a new connection may close the previous one. The guide counts it among the common causes of disconnects and reconnect loops, and its advice is to ensure only one active connection per subscription.